A reliability technician finds a machine stop logged as 45 minutes long, although its start and end times are two hours apart. He wants to know which figure went into the month's downtime.

On the short Operations page from the morning-plant-pulse skill in the Claude for Manufacturing plugin, a stop whose duration disagrees with its timestamps has those minutes held out. The full Operations page does the same, under step 4 of the daily-production-report skill. Because both pages treat the conflict alike, the short page's Month view always equals the full page.

The disagreement stays visible. The conflict is listed on the stop's row and under each table, so the technician can find the stop there and see that its minutes were held out.